**I'm new to running IT here, and I just read that Claude Cowork can have a security sensor in its virtual machine. Is something going to show up on our users' computers on its own?**

Nothing is installed until IT deploys it. In the Claude Cowork EDR sensor beta, announced by Anthropic on November 2, 2026, the sensor in question is an endpoint detection and response (EDR) sensor that runs inside the virtual machine where Cowork runs code on the user's computer. Two conditions apply to the installation. The sensor has to come from a supported vendor, and IT has to deploy it through MDM (mobile device management, the tooling used to manage an organization's devices). Until your IT team takes that step, the beta puts no sensor in place.